# Compatibility note: sharing one Claude Code keybindings file across versions

A `~/.claude/keybindings.json` copied between machines may meet different Claude Code versions. Four version thresholds affect bindings for lists (the `Select` context) and for the slider that `/effort` opens with no arguments (the `EffortSlider` context).

| Version | What depends on it |
| :- | :- |
| v2.1.257 | Minimum for `effortSlider:thisSessionOnly` |
| v2.1.280 | Earlier versions ignored Home, End and first/last bindings in most lists outside the list panels |
| v2.1.283 | Earlier versions used fixed paging keys in the `/mcp` tool list |
| v2.1.284 | Minimum for the other three slider actions |

**Slider actions.** `effortSlider:thisSessionOnly`, on s by default, limits the focused effort level to the current session and has the lowest requirement, v2.1.257. The v2.1.284 group consists of `effortSlider:decreaseEffort` (Left, one level lower), `effortSlider:increaseEffort` (Right, one level higher) and `effortSlider:toggleUltracode` (Tab). The last of these turns ultracode on or off for the session, provided the slider offers it.

**List behavior now.** Panels such as `/skills`, `/mcp` and `/tasks` apply your bindings for `select:pageUp`, `select:pageDown`, `select:first` and `select:last`. In most remaining lists, your bindings for `select:first` and `select:last` take effect, and the PageUp and PageDown keys do the paging.

**List behavior earlier.** Prior to v2.1.280, those remaining lists responded neither to Home and End nor to custom `select:first` and `select:last` keys. Prior to v2.1.283, the `/mcp` tool list paged with PageUp and PageDown regardless of the user's bindings.

**Example.** On a machine running v2.1.281, a custom `select:last` key works in most lists and a binding for `effortSlider:thisSessionOnly` meets its minimum. A custom paging key does not page the `/mcp` tool list, and the three v2.1.284 slider actions fall short of their required version.